How long a device waits between token requests in Zoom's Device Authorization Flow is decided by Zoom, and the wait is usually 5 seconds. Zoom gives the figure in seconds, so the Zoom plugin's OAuth flows guide (anthropics/knowledge-work-plugins) converts it to milliseconds with the line below before polling begins. The number a device has to honor is the polling interval, delivered as `interval` in the response of the `/devicecode` endpoint.

```javascript
const pollInterval = interval * 1000; // Convert to milliseconds
```